Ravi, a product manager, had Claude build a comparison spreadsheet in a Slack thread last week and never asked to see the file. Today he returns to the thread, asks for it, and Claude can't find it.

Claude Tag works on each Slack thread in an isolated workspace, and that workspace is recycled after a period of inactivity. What survives is work that left the workspace: anything pushed to a branch, opened as a pull request, or posted into the thread. Files that existed only inside the workspace don't survive. Ravi's spreadsheet was never posted or pushed, so Claude needs to make it again. He mentions `@Claude` and asks it to recreate the file. Asking Claude to post the result into the thread this time keeps a copy outside the workspace.